**`admin.pooled_conflict_rule` and `admin.pooled_priority_order`**

`admin.pooled_conflict_rule` and `admin.pooled_priority_order` are two settings for the Claude apps gateway, both added in Claude Code 2.1.319. They deal with pooled group budgets in the case of a developer who is in several groups. For such a developer, the settings determine which pooled group budget pays first.